Either a JSONL audit file on a writable path or a startup error reporting that export is unavailable: those were the results a reference project expected after enabling OCSF JSON export in NVIDIA OpenShell 0.1.2. OpenShell's docs say the file is "written to `/var/log/openshell-ocsf.YYYY-MM-DD.log` inside the sandbox". What the project found under the docker driver was a supervisor container with an empty, root-owned `/var/log`, a read-only root filesystem, and the identity `65534:65534`. The observation comes from openshell-policy in the anthropics/claude-quickstarts repository.